**Who can configure role-based permissions in a Claude Enterprise organization**

The access needed depends on which part of the setup a person performs. Turning a feature on for the whole Claude Enterprise organization takes the Owner role. Changing a member's role takes the User Management permission at the Manage level. To begin configuring role-based permissions at all, a person must be an Owner or Primary Owner, or hold a custom role whose Identity & Access permission is set to Manage.